**Thirty days after the last dose, and the exceptions**

Thirty days after the last dose is where adverse event collection stops for a drug trial, but there are exceptions. Device studies may continue for 90 days, 6 months or through the final visit, long-acting agents and biologics may extend the period, and related serious adverse events keep being collected past day 30. At the other end, the protocol has to state whether collection starts at informed consent or at first dose; anything between the two is recorded as medical history. These rules come from subsection 8.3.4 in Anthropic's clinical-trial-protocol skill (anthropics/healthcare repository).